Only colleagues who need it to do eligibility checks may be shown the file that Anthropic provides for deciding which of your customers ("end customers") qualify for zero data retention (ZDR) on Claude Platform. Your Agreement with Anthropic treats the file as confidential, so keep it inside your organization and use it for nothing except that check. This file is the ZDR eligibility list. Anthropic releases it version by version, each release a full CSV file identified by its own ID beginning with `elst_`.